How often will it interrupt me, and when does it end? A developer asks both questions before letting Claude tune a hotel's guest-messaging assistant, expecting two separate settings.

The `/claude-api hillclimb` workflow, which edits a Claude app and reruns its eval in rounds, settles both with a single choice. It first states the size of one full pass as N cases × R reps (repetitions) on the chosen model, with a rough duration; for the hotel that is 120 cases × 3 reps in about 25 minutes. Against that figure the developer picks one of three modes:

- **Until plateau** (recommended): continue until gains flatten or a guardrail metric regresses outside noise, then report.
- **One round at a time**: report and ask after every round.
- **N rounds**: run N, report, ask whether to continue.

The answer is both the stopping condition and the check-in cadence. Between check-ins the loop runs autonomously.